**I set "Assignment required?" to Yes on M365 MCP Server for Claude. Some of our staff use the Microsoft 365 connector in claude.ai too, not just Claude Desktop. Am I done?**

Not yet. When people in your tenant also use the Microsoft 365 connector in claude.ai, a second Microsoft Entra app needs the same treatment: **M365 MCP Client for Claude**. Repeat the change there by assigning the users or groups and then requiring assignment. Anthropic's support article "Set up the Microsoft 365 connector" describes that part.

Also check that your claude.ai users are assigned on **M365 MCP Server for Claude** itself. The claude.ai connector and the remote connector for Claude Desktop on 3P share that app, and only assigned users can get a token for it once assignment is required.